A pull request adds `cache_control` markers to a contract-drafting tool's Claude API calls. Two reviewers read the diff, agree that the placement looks right, and want to mark prompt caching as done.

Reading the code does not establish that the cache is being hit. A cache hit means a request read its prefix from the cache and skipped reprocessing it, and that depends on what is really sent. A change to the model, the tools or a request setting, or an edit to anything already sent, can restart the cache even when the markers look correct.

Prompt cache hits should be verified from the usage data. The team should run real multi-call conversations through the tool and look at whether usage shows cache reads on the calls that repeat the prefix. If reads are missing for no visible cause, cache diagnostics shows what changed.